Matching PostgreSQL major versions is a requirement when you load a self-hosted Claude Managed Agents backup for testing on Kubernetes: the restore tool and the database server must share one. First, a database administrator on the `postgres` database creates the target:

```sql
CREATE DATABASE <database>_restored OWNER <role>;
```

Then, using your own backup and key paths and a connection string naming `<database>_restored`, decrypt with `age` and load with `pg_restore`:

```bash
age -d -i cma-backup.agekey cma_server-<old-version>.dump.age \
  | PGSSLMODE=require pg_restore -d '<connection-string-for-restored-database>' --no-owner --exit-on-error
```

Keep servers off the new database.